**Upload first, ask afterward**

A workflow may run in two stages: a floor plan image goes up through Anthropic's Files API, and a later Claude Messages API request asks a question about it. The second stage has to identify the uploaded image instead of embedding base64 data or giving a web address. The Messages API accepts three ways of supplying an image, and the one that matches this workflow is the `file` source type, set as the `type` inside the image block's `source` object.